# How to set up first alerts for Claude Code self-hosted runners

These steps cover the runner, the process that executes Claude Code cloud sessions on your hosts in a self-hosted environment (public beta, Team and Enterprise plans). Point Prometheus at each runner's `GET /metrics`, which shares a port with `/healthz`.

**1. Watch polling.** `claude_code_self_hosted_runner_last_poll_age_seconds` is the time since the last successful poll, and a value over 60 deserves an alert. Pair it with the cumulative count of PollWork failures, which the `error_kind` label splits into `transport`, `timeout`, `5xx`, `429`, and `4xx`. All five series exist from process start.

```promql
claude_code_self_hosted_runner_last_poll_age_seconds > 60
rate(claude_code_self_hosted_runner_poll_errors_total[5m]) > 0
```

**2. Watch memory.** On Linux with Claude Code v2.1.347 or later, `claude_code_self_hosted_runner_memory_available_bytes` approximates the memory left before the kernel kills processes. The runner logs `memory is running out` once that value drops under 10% of `claude_code_self_hosted_runner_memory_limit_bytes`, the limit of its container or machine. Respond by lowering `--capacity` or adding memory.

**3. Watch the environment secret.** From v2.1.346, `claude_code_self_hosted_runner_environment_secret_expiration_timestamp_seconds` holds the Unix time at which the runner's environment secret expires. No runner can register with an expired secret, so create a new one on the environment's **Configuration** tab ahead of that time. A runner started with a work order doesn't publish this series.

**4. Watch queue time.** If you run no autoscaling orchestrator, alert on the histogram `claude_code_self_hosted_runner_session_queue_wait_seconds` (v2.1.346 or later). It records how many seconds each session spent in the environment's queue before a poll assigned it to the runner. It takes no sample from sessions that are still waiting.